# How to tell whether a line in anthropic-sdk-python is generated

Most of the Anthropic Python SDK comes from a code generator, but its generated files carry no marker comment, and hand-written methods, imports and whole blocks live inside many of them, `_client.py` and `_base_client.py` included. The path alone cannot settle who wrote a line, so the repository's CLAUDE.md tells contributors to check the git history before changing one.

**Step 1: find the generator's commit.** Every commit the generator produced has a `Stainless-Generated-From: <sha>` trailer, a line of metadata in the commit message. Hand-written commits have none. The SHA names the generator's own output for that commit, free of custom code. This command prints the latest one:

```sh
git log -1 --grep='Stainless-Generated-From' --format='%(trailers:key=Stainless-Generated-From,valueonly)'
```

**Step 2: fetch it.**

```sh
git fetch origin <sha>
```

**Step 3: diff the file against it.** For the messages resource, the command is:

```sh
git diff <sha> -- src/anthropic/resources/messages/messages.py
```

**Step 4: read the result.** Lines that show up only on your side are custom code. If the line you want to change is present in the generated commit, the fix probably belongs in the generator.

**Step 5: take generator-owned problems upstream.** CLAUDE.md classifies the common cases. When generated plumbing is broken, such as retries, SSE parsing or serialization, that is a generator bug. When the generated types can't parse a real response, that is a spec bug, a fault in the OpenAPI spec that the SDK is generated from. The model name used in `tests/api_resources/` also has an upstream origin: it comes from the spec's `example`.